**Brief notes show up, detailed ones don't**

A developer's interface displays the opening plan from Claude Opus 5.6 and one-line remarks between tool calls, yet any update of several sentences is absent. Length explains the gap. Once an update exceeds a sentence or two, it stops arriving as a `text` block, and an interface limited to `text` never sees it. It comes instead as a progress-update `thinking` block, a block type that has no content under default settings.